Vercel's Andrew Qu, who built the skills.sh registry for agent skills, said in a Q&A with Anthropic that he had seen legal skills, marketing skills and sales skills. More broadly, he said that for anything that is a process someone wants to embed into an agent, he had seen people make a skill. Qu ranked these among the best and most novel use cases, especially as coding agents get so good at coding that they need to get better at other things too.